An External Storage ID takes one of two forms. The usual one begins with the prefix `estrg_`. The other is a bucket ARN, `arn:<partition>:s3:::<bucket_name>`, with `<partition>` standing for the partition of the region the bucket is in; it applies through Claude Platform on AWS when the storage's `provider_config.type` is `aws`. Either form appears in the read-only `id` of `anthropic_beta_external_storage`, a resource in the Anthropic Terraform provider.